A brand protection manager notices that her company's new bottle looks a lot like a competitor's well-known shape. The worry is appearance, not how the bottle works. The `fto-triage` skill in Anthropic's ip-legal plugin, from the claude-for-legal repository, analyzes utility patents, but it tells Claude to cross-flag trade dress as a parallel track when a product's appearance is the risk.

The skill's reasoning is that the same facts may be a §43(a) product-configuration claim. It names two requirements for such a claim. One is secondary meaning, under *Wal-Mart Stores, Inc. v. Samara Bros., Inc.*, 529 U.S. 205 (2000). The other is non-functionality, under *TrafFix Devices, Inc. v. Marketing Displays, Inc.*, 532 U.S. 23 (2001). Claude raises the flag as part of a draft for attorney review, and a lawyer verifies and decides.